Tomás administers the GitHub repository for a logistics app. He wants database migrations always seen by a human, and he is tempted to lower GitHub's approval count today, ahead of turning on the automated gate next week.

His gate is Claude Approvals, a pull request check driven by the policy file `.claude/approvals.yml`. Before he moves that policy from observe mode, where the check normally counts as passing, to enforcement, he has decisions to make. First, he picks the files that need a person's approval whatever Claude finds, and narrows a rule's `paths` list to those files. Second, he lists the branches whose merges the check should gate.

The approval count has to wait. He should change the number of approvals that GitHub requires only after the last step of the switch, which is confirming that Approvals blocks a merge.